An administrator who wants to see which invites exist for their organization can retrieve them programmatically from the Claude API. The operation for this is a `GET` request to `/v1/organizations/invites` on `https://api.anthropic.com`. Its name is List Invites, and it belongs to the beta organization API. With no filters applied, the request covers pending, accepted and expired invites, returned one page at a time in an array called `data`.